An industry analyst tracking AI vendors wants to know whether a single large bank customer can influence what a vendor builds for everyone else, and how quickly such a customer's use has broadened.

Anthropic addressed both points on November 9, 2026, in its article about JPMorganChase. It said that over the past year the firm's use of Claude had grown from software engineering to cyber defense to tools for financial advisors. Anthropic also said that what JPMorganChase asks of it is shaping what it builds for other regulated institutions. On its goal, Anthropic wrote: "Claude working inside the controls of one of the world's largest financial institutions is what we are building toward." The analyst can attribute each of these statements to Anthropic.